**The `subject_prefix` field and Idira SWA identities**

A SPIFFE ID names a workload. Idira Secure Workload Access (SWA) places it in the `sub` claim of the JWT-SVID, a short-lived token that the workload exchanges for a Claude API access token through Workload Identity Federation. The federation rule's `subject_prefix` is matched against that ID. A full SPIFFE ID is the narrowest value, and `*` is meant only for IDs in which a part changes.

When the changing part is a pod or container name at the end of the ID, `*` takes its place:

```
spiffe://prod.example.com/k8s-nodegroup/ns/my-namespace/sa/my-service-account/*
```

A `subject_prefix` that ends in `*` admits every workload whose ID begins with the prefix. The slash before the asterisk therefore matters: without it, `my-service-account-2` is matched too.

When the name sits earlier in the ID, the `*` goes at that position. The prefix then says nothing about what follows, so the rule needs a `condition` that checks the remainder of the ID.

Custom SPIFFE ID templates call for a two-stage approach. The rule is first created with the ID that the template is expected to produce, and the claims of a JWT-SVID are then checked to confirm that ID.

A prefix that does not fit the token surfaces as a failed exchange with the reason `match_subject_prefix`. The remedy is conditional: if `sub` is the SPIFFE ID of the workload or of its spiffe-helper (the tool that keeps a current JWT-SVID in a file), `subject_prefix` is updated to match it.